A retired architect has two Claude accounts and wants to close one. The account she's leaning toward deleting is the one where she chose her username and shows her floor-plan artifacts.

Deleting a Claude account also removes its Claude profile, the page at claude.ai/u/your-username. She can't rescue the name first by moving it, because a username is tied to the account it was chosen on and can't be transferred. Profiles are in beta and can be created only on an Ultra plan.

If she wants the profile to survive, that is the account to keep. If she only wants it out of public view, she can click her initials or name in the lower left corner, click "Profile," select "Public," and turn Public profile off, though added artifacts stay public.